`demo-app/` in the Sentry autofix quickstart (anthropics/claude-quickstarts) is the sample project for a first trial. It is copied out and pushed as its own GitHub repository:

```bash
cp -r demo-app ~/sentry-autofix-demo && cd ~/sentry-autofix-demo
git init -b main && git add -A && git commit -m "Checkout service"
gh repo create sentry-autofix-demo --private --source . --push
```

The user starts it with `npm start`, runs `npm run break` in it, looks up the new issue's short ID with the Sentry plugin or in Sentry, and runs `npm run fix -- <SHORT-ID>` in the quickstart. A fix takes a few minutes, and Seer alone can take five.